**Branching a conversation without losing the original**

A "try a different approach" button lets someone explore a new direction while their existing thread stays exactly as it was. Building one requires a duplicate of the conversation's transcript in a separate file, with new message IDs in place of the old ones. In the Claude Agent SDK for Python (v0.1.51 or later), `fork_session()` produces that duplicate and does not modify the source session.

```python
from claude_agent_sdk import fork_session

fork = fork_session(original_id, directory="/path/to/project", title="Alternative approach")
print(original_id, fork.session_id)
```